Luis, a front-end developer, wants to try one of the official example servers over his lunch break. He assumed he would need to clone the repository and build it first, and he would rather type a single command.

TypeScript-based reference servers for the Model Context Protocol (MCP), whose servers give language models secure access to tools and data, can be run directly with `npx`. For the Memory server, a persistent memory system based on a knowledge graph, the command is:

```bash
npx -y @modelcontextprotocol/server-memory@2.2.2
```

The `@2.2.2` suffix pins an exact version, and one should always be given. Luis checks the package's npm page for the current version and updates the pin when a security fix is released. That pin does not extend to the package's dependencies.